**Q: I can't touch the code of this old Java MCP server, and it rejects Claude Code's elicitation capability. Am I blocked until someone upgrades it?**

There's a fix on the Claude Code side. For a server on Java MCP SDK 0.11.0 through 0.17.0, add this field to that server's entry in your MCP configuration:

```json
"bareElicitationCapability": true
```

Restart Claude Code, and `/mcp` then lists the server as connected. You need Claude Code v2.1.281 or later for the field, which is accepted on stdio, `sse`, `http`, and `ws` entries. Treat it as temporary: once the server moves to Java MCP SDK 0.17.1 or later (Spring AI 1.0.7+ or 1.1.6+), take the field out.